**Critical-path removals in `default`, `acceptEdits`, and `dontAsk` modes**

`default` (shown as Manual), `acceptEdits`, and `dontAsk` are Claude Code permission modes, and each has a default outcome for a critical-path removal, meaning a dangerous delete such as `rm -rf ~` or `rm -rf` on your working directory. In `default` and `acceptEdits`, Claude Code asks you to approve the command. In `dontAsk`, it denies the command. These are defaults, and in some permission modes an ask rule or a `PermissionRequest` hook can change what happens.